**Q: Costs are creeping up and I can't tell why. I heard Claude can sort my FreshBooks spending by type. Is that true?**

It is, going by the FreshBooks connector's listing in the Claude marketplace. The listing says you can ask Claude to break your expenses down by category, so that you can see what is driving your costs and spot trends before they become problems. You phrase the request in plain language, for example "Break my expenses down by category," and Claude answers with data pulled from your FreshBooks account. Because the connector is read-only, Claude reports on the expenses without making changes to them.